To tame slow outliers, a developer of a live sports-commentary assistant fires a duplicate Claude API request whenever the first one lags and keeps whichever answers first. The client also resends calls that fail. Now she wants to shrink uploads during long match conversations.

A message thread shrinks them by letting each call after the first send only new messages. It clashes, however, with techniques that send one call twice. Her duplicate-and-race workaround is a hedged request, which is one such technique, and a client retry is another.

She can't assume the thread stacks cleanly with either. The step to take is checking both behaviors against the thread's field rules and unsupported features before combining them. When she times a threaded version, failed continues (follow-up calls on the thread that can't go on) and retries count toward the measured time to first token.